**Tracking attendee count and chat permission changes in a Zoom webinar**

An app embedding a Zoom webinar on the web can be notified when the number of attendees updates and when chat permissions change. The updated number arrives in `payload.attendeeCount`. As the Zoom plugin's Meeting SDK webinars reference in anthropics/knowledge-work-plugins documents, the count comes with the `webinar-attendee-status` event, while a change in chat permissions triggers `webinar-allow-attendee-chat`.

```javascript
client.on('webinar-attendee-status', (payload) => {
  console.log('Attendees:', payload.attendeeCount);
});

client.on('webinar-allow-attendee-chat', (payload) => {
  // Chat permissions changed
});
```